A newly hired legal operations lead asks who should approve a disputed contract clause and is told that the team's approval rules are missing. She wants to know where those rules were supposed to be.

In Anthropic's commercial-legal plugin, from the anthropics/claude-for-legal repository, the escalation-flagger skill takes its escalation matrix, the table of who approves what, from one place: the `## Escalation` section of the practice profile, a file describing how the team works.

```
~/.claude/plugins/config/claude-for-legal/commercial-legal/CLAUDE.md
```

The skill tells Claude to say so when that section is missing or vague. The plugin's cold-start interview, the conversation on first use that learns the team's playbook positions and escalation rules, should have captured it. If the interview didn't, the practice profile needs editing, so her fix is to write the team's rules under `## Escalation` in that file.